An energy company's DevOps engineer has booked an hour to enable safeguards for an internal report generator and wants the prerequisites settled beforehand. The team also plans to supply its own encryption key.

Before setting up Enterprise Frontier Safeguards (EFS), a beta feature, on Claude Models on Google Cloud (Anthropic managed), she needs:

- The role `roles/claude.admin` on the Google Cloud project whose organization will use EFS.
- Access to EFS for the organization. Getting access can change settings that can't be changed back, so she should review its effects first.
- Customer-managed keys turned on for the organization, which is required only when using your own key.

The third item applies to her team because of its key plan. Bringing a key is optional: a workspace without one uses an Anthropic-managed key.